Four record types in the Salesflare customer relationship management (CRM) system have both a tool for adding and a tool for editing from Claude: accounts, contacts, opportunities and tasks. Adding is handled by `create_account`, `create_contact`, `create_opportunity` and `create_task`. Editing is handled by the matching `update_account`, `update_contact`, `update_opportunity` and `update_task`. All eight belong to the Salesflare connector for Claude, which writes according to the connected Salesflare user's permissions.